The second database used to test a self-hosted Claude Managed Agents backup, `<database>_restored`, must not have a server started on it. A server there would run the backup's unfinished turns again and call your inference provider and MCP servers. If you use the Files API, it could also delete your stored files.